Developers who want Claude to find security concerns in their code and then repair them gained two ways to do so on August 6, 2025. On that date Anthropic announced a new `/security-review` command and a GitHub Actions integration. Together, these two features make up what Anthropic called automated security reviews in Claude Code.